# How to Tighten a Customization Posture in Claude Enterprise

The customization posture is the set of rules for how freely members create and share skills, plugins, and projects. Most of its settings are freely reversible: a change applies from that point on and needs no undo work. Loosening is free, since members simply gain room. Tightening calls for deliberate care, because two settings treat existing content in opposite ways.

1. **Work out who depends on public projects.** A project is a workspace with its own context and files. Switching off "Public projects" reaches what already exists: each public project becomes private, and anyone who wasn't added to it loses access. Switching the setting back on does not make those projects public again.

2. **Change Publishing, and expect the library to look the same.** Publishing governs member submissions to the organization library. Moving to a stricter value, such as from "Open" to "Requires review", removes nothing. Published items stay in the library until an Owner removes them.

3. **Review the skills in heavy use against the new rule.** The stricter setting left them in place, so checking them is a separate job.

4. **Remove the skills that don't meet the rule.** Be sure before each removal, because it can't be undone. Removing a skill from the library permanently deletes it and all of its versions for everyone, and people who have it turned on lose it right away.

| Tightening change | Effect on existing content |
|---|---|
| "Public projects" off | Public projects turn private and remain private |
| Stricter Publishing | Published items remain until an Owner removes them |